**Why wrapped tool arguments need `json.loads`**

Wrapped tool arguments arrive as a JSON string rather than a Python dictionary, so a client has to parse them with `json.loads` before running the tool. The surrounding steps are to visit each entry of `tool_input["invocations"]`, execute it through your dispatcher (`process_tool_call` below, with a placeholder tool), and combine the outputs with `"\n".join(results)`. This is how the Claude Cookbook recipe of March 5, 2025 executed its Claude API meta-tool for bundling calls, `batch_tool`.

```python
import json

def process_tool_call(tool_name, tool_input):
    if tool_name == "get_time":
        return f"The time in {tool_input['location']} is 12:32 PM."
    raise ValueError(f"Unexpected tool name: {tool_name}")

tool_input = {
    "invocations": [
        {"name": "get_time", "arguments": '{"location": "San Francisco, CA"}'}
    ]
}

results = []
for invocation in tool_input["invocations"]:
    results.append(
        process_tool_call(invocation["name"], json.loads(invocation["arguments"]))
    )
output = "\n".join(results)
```